Greptile, an AI code review agent built on the Claude Agent SDK, caught a precision calculation bug in PhysicsNeMo, an open-source repository from NVIDIA. The engineer initially disputed the finding. According to Anthropic's case study, the agent responded with additional evidence, including comparisons to similar functions across the codebase and relevant git history, and the engineer acknowledged that the catch was correct.